**Q: Who at our company can set us up to offer Enterprise Frontier Safeguards, and do we need anything from Anthropic first?**

On Claude Platform, an Organization Admin carries out every step of the setup for offering Enterprise Frontier Safeguards (EFS) to customers. That admin works in the organization that carries your customers' traffic. Before starting, your company needs Anthropic's approval to offer EFS. Approval has a limit worth checking: not every approved company can offer EFS for a promptable offering. If that describes your product, don't treat the general approval as proof that it is covered.